**Q: Late in a long Claude API conversation with tools, I got a turn with some thinking and no answer text at all. How is that possible?**

One way this happens is that the conversation hits the context window limit while Claude is still writing its thinking block. The context window holds the conversation history plus the output being generated, and thinking tokens are part of that output. By a late turn, tool definitions, messages, tool use blocks and tool results may fill most of the space. If the limit arrives during thinking, the output is cut off there and the turn has no text response. For long-running conversations, server-side compaction (beta, for Claude 4.6 and later models and Claude Mythos Preview) summarizes earlier content so work can continue.